Should details from earlier thinking blocks survive automatic summarization? If so, the default summarization prompt is the one to keep on Claude Fable 5.2 and 5.1, Claude Mythos 5.2 and 5.1, Claude Opus 5.6 and 5.5, Claude Sonnet 5.6 and 5.5, and Claude Haiku 5.5. These models summarize only the visible conversation when a custom prompt is supplied, so a detail that exists solely in thinking is dropped. The custom prompt is the `instructions` parameter (`Instructions` in C# and Go) of beta threshold compaction, the `compact_20260112` edit in the Claude Messages API.